At month end, an accountant named Fatima reconciles her company's Zoom spending. A developer has set up a feed with one finance-related permission, and she now asks for invoice-level data too. He wants to know whether the permission he already has is the one listed for it.

It is not. The partner-built Zoom plugin for Claude ships `granular-scopes.md`, a reference that pairs Zoom API endpoints with granular OAuth scopes, the permission strings an app requests. It treats the two billing endpoints separately. "Get billing reports" is paired with `report:read:billing`, and "Get billing invoice reports" with `report:read:billing_invoice`. Each has an `:admin` and a `:master` form:

```
report:read:billing:admin
report:read:billing:master
report:read:billing_invoice:admin
report:read:billing_invoice:master
```

To give Fatima both reports, the developer picks one scope from each pair.